`IOException` from `System.IO`, a .NET class, is the one to catch in the Claude C# SDK when a connection drops in mid-stream. Python's counterpart is `httpx2.TransportError`, which covers a drop or a stall and comes from `httpx2`, the SDK's HTTP library. TypeScript depends on how the stream was started: `client.messages.stream()` gives `AnthropicError`, whereas `stream: true` gives the runtime's own error, such as `TypeError`.